**Which environment variables does a Zoom App absolutely need?**

Three keys are marked as required in the Zoom Apps SDK environment variables reference, part of the partner-built Zoom plugin in Anthropic's knowledge-work-plugins GitHub repository. They go in the app's `.env` file:

- `ZOOM_APP_CLIENT_ID` is used for OAuth and for the app's identity.
- `ZOOM_APP_CLIENT_SECRET` is used for the OAuth token exchange.
- `ZOOM_APP_REDIRECT_URI` is the OAuth callback URL.

The other standard keys carry weaker labels. The reference marks `ZOOM_APP_URL` as usually required, `SESSION_SECRET` as recommended and `ZOOM_APP_BASE_URL` as optional. It also says that `ZOOM_APP_CLIENT_SECRET` should be kept server-side only.